A correlation between team throughput and adoption of a coding agent is what Andy Fang reported seeing after an inflection point that he dated, with a "probably", to late 2025 or early 2026. The tool had arrived earlier, at some point in 2025, when people first started using it. Fang is co-founder and CTO of DoorDash, and the tool was Claude Code. He described this timeline to Boris Cherny, who created Claude Code at Anthropic, in the interview series Office Hours.